How you leave the creation form for signing in with Claude (beta) depends on the client type. Public clients click **Create**. Confidential clients, which configure client authentication afterward, click **Continue** followed by **Skip for now**. Next, copy the client ID from the app's page; it's a public value. To give the app a homepage and logo, open the Claude Console tab named **Appearance**.